**Q: I've made some edits to the Anthropic Terraform provider and I'd like to see whether they break compatibility before CI tells me. What exactly do I type?**

Run tfcompat, the provider's breaking-change check, from the root of the anthropics/terraform-provider-anthropic repository. You need Go and Terraform 1.15 or later.

```sh
git worktree add ../base origin/main # or the branch your change targets
go run -C tools/tfcompat ./cmd/tfcompat -seeds "$PWD/tools/tfcompat/seeds.json" "$PWD/../base" "$PWD"
```

The first command creates a worktree of the base in `../base`; swap `origin/main` for another branch if your change targets one. The second command runs the tool with `tools/tfcompat/seeds.json` passed to `-seeds`, followed by the base directory and then your current directory as the head.